**Three Opus models in eleven weeks: a textbook passage**

Between late November 2025 and early February 2026, Anthropic's Opus line gained two members and lost one.

Claude Opus 4.5 came first, on November 24, 2025. Anthropic presented it as its most intelligent model, joining maximum capability with practical performance, and named complex specialized tasks, professional software engineering and advanced agents as its ideal uses. Vision, coding and computer use saw step-change improvements, and the price point was more accessible than that of previous Opus models.

That model then served as the landing place for users of Claude Opus 3. When `claude-3-opus-20240229` was retired on January 5, 2026, all requests to it began returning an error, and Anthropic recommended Claude Opus 4.5 for significantly improved intelligence at a third of the cost. Researchers could request continued API access to Claude Opus 3 through the External Researcher Access Program.

Claude Opus 4.6 followed on February 5, 2026 as the most intelligent model for complex agentic tasks and long-horizon work. Adopting it involved more than changing a model name, because two request patterns were affected. Prefilling, in which the developer supplies the beginning of the assistant message, is not supported on Claude Opus 4.6. Manual thinking, configured as `type: "enabled"` with `budget_tokens`, was deprecated for the model. In its place Anthropic recommended adaptive thinking:

```
thinking: {type: "adaptive"}
```

The two changes differ in force. Manual thinking was deprecated on Claude Opus 4.6, while assistant prefill is simply unsupported there.